An additive change to the final event is the fix for a streaming proxy or wrapper that hides response metadata from a Claude app eval. If the wrapper does not surface `model`, `usage` or `stop_reason`, the eval report cannot derive cost or flag truncation. Adding those fields to the last event the wrapper emits is a small change, and it lets the eval runner record them for every case.